In a spreadsheet for a financial-news digest built on the Claude API, an analyst multiplies production token counts by a top model tier's prices. Production runs at a higher effort than the low setting she intends to test. The total looks unaffordable, and she is ready to drop the tier.

Her estimate is mismatched on effort. A token profile measured at a different effort overstates a low-effort cell by roughly the ratio between the efforts. At the cost-plausibility screen, which decides which tiers stay in a model × effort search, this error pushes toward silent exclusion: the tier goes untested and the mistake can pass unnoticed. She should project from a low-effort profile measured on the old model, or else discount her production profile by the effort ratio measured in the round-0 diagnostic before judging the tier.